Whether a retry is worthwhile depends on which link conflict the Verification Portal for Claude Platform reports. One more attempt is right for a verified Azure subscription, provided your own customers don't use Claude through your product, with the account team as the next step on a repeat; that message is “Claude usage in this subscription is already linked somewhere else”. Retrying can't help where the account itself is linked elsewhere, since only one link can exist at a time. Check your other organizations and have the account team or Anthropic support move it; that message is “This account is already linked somewhere else”.